Hiding Figures on a Laptop Before Guests Arrive

Helen, a retired schoolteacher, keeps her laptop on the kitchen counter and often has Claude's Personal Finance feature open in her browser. Her book club meets at her house, and she wants her account totals out of sight before people wander in for coffee.

Personal Finance, which is in beta, has a privacy mode that hides balances. On the web or in the desktop version of Claude, it is switched on from a menu inside Personal Finance itself. Helen opens Personal Finance, clicks the 3 dots menu, and chooses Turn on privacy mode. The full path is Personal Finance > 3 dots menu > Turn on privacy mode. The same steps apply whether she uses the browser or the desktop app. Her balances are then hidden, though any chats stay visible.